**`CLIENT_ASSERTION_FILE` holds a changing value**

`CLIENT_ASSERTION_FILE` is where Linked billing samples look up the file containing the client assertion, a JWT from the developer's identity provider for the app's **Expected audience**. The JWT in that file rotates. Samples that use the variable therefore open the file again for each request to `auth.claude.com` and don't rely on a copy loaded earlier. Linked billing, which bills Claude API requests to a customer's Claude organization, is in beta.